**A 60-second timeout is too short for marketplace validation**

If an HTTP client gives up after 60 seconds, it may abandon a plugin marketplace validation that is still running normally. In the Plugins API for Claude Enterprise, a call to `validate_repository` or `validate_archive` can run for up to 120 seconds, and the client's timeout should be set well beyond that. A validation that runs out of time is described in the report itself, through `manifest_error_code: "marketplace_validate_deadline_exceeded"`.